Which secrets go in the vault? A developer at a library consortium is preparing the deployment that will let Claude query the shared catalog. The team has chosen to make its own certificates, and his draft lists two tokens plus a network request to open `api.anthropic.com`.

The draft can shrink. A tunnel stack, the software deployed for an MCP tunnel in Claude Enterprise, needs a connect token when it runs with your own certificates. It needs no setup token and no access to `api.anthropic.com`.

The reason is who handles the certificate authority (CA). Under the setup token option, the stack's setup component creates and adds the CA. With your own certificates, you create it and an Owner or Primary Owner adds it in claude.ai. He keeps the connect token, strikes the setup token and withdraws the network request. This holds for both "your own CA" and "your own server certificate".